Whether an AWS KMS key ends up tied to a workspace or to a whole organization comes down to which Claude product you run. If the procedure in front of you is add, verify, then attach to a workspace, you're setting up customer-managed encryption keys (CMEK) on Claude Platform. If it consists of adding one key that applies organization-wide, you're setting up CMEK on Claude Enterprise. In either product, creating the key in AWS comes first, and the final step in Claude can't be reversed.